**New evidence after we already answered a Safety Case**

*Say we answer a Safety Case today and find something in our logs next week. Is there a reopen or amend call?*

Plan on having one answer. A Safety Case is what Anthropic sends your team to investigate, with a list of flagged messages. In the Safety Cases API, a beta part of the Compliance API, responding closes the Safety Case, and you can't change the response later. A different valid response sent afterward gets a 400 error with the code `case_closed`.

Complete the investigation first: read the flagged messages listed in `transcripts`, check your own logs, and settle on a finding. You have 7 calendar days from the Safety Case's `created_at` to send it. Save the messages as soon as the case arrives, because they expire.